**paymentToInternalAccounts**

`paymentToInternalAccounts` is a TRES query that the `tres-invoice-bill-matching` skill, part of the TRES Finance plugin for Claude Code, lists as its operation for COA-mapped payment accounts (COA stands for chart of accounts). The skill attaches a warning to it. The query maps wallet to asset on the TRES side and is useful for payout workflows, but it does not supply `depositAccountId` for the `matchApAr` mutation, which links a sub-transaction to an invoice or bill. Claude is told not to reach for it when filling that field.